**Newcomer:** I found `ant auth login`, `ant auth logout` and `ant auth status`, but nothing under `auth` seems meant for changing a profile's settings. Where does that live in the Claude Platform CLI?

**Expert:** Look at the `ant profile` command group, which reads and edits profile state directly. `list` and `get` inspect it, and `set` changes it:

```bash
ant profile list
ant profile get --profile other-ws
ant profile set workspace_id wrkspc_01... --profile other-ws
```

`set` writes six keys: `workspace_id`, `base_url`, `organization_id`, `scope`, `client_id` and `console_url`. The `auth` commands still matter after a workspace change, because `set` does not rebind issued credentials. A fresh `ant auth login` under that profile produces the token for the new workspace.